**Q: Our reviews usually end with everyone nodding and nothing changing. What kind of next steps does Anthropic's metrics-review skill ask Claude to propose?**

The metrics-review skill in Anthropic's Product Management plugin includes a Recommended Actions part that calls for specific next steps based on the analysis. These fall into four types. Investigations to run dig deeper into a concerning trend. Experiments to launch test hypotheses about what could improve a metric. Investments to make double down on what is already working. Alerts to set let the team monitor a metric more closely. The list includes acting on good results as well as bad ones, since investments are aimed at what works.